# Reference card: the image block in Claude's Messages API, field by field

Vision is Claude's ability to read pictures alongside words in one Messages API request. Each picture travels in its own content block, and that block has two `type` fields at different depths.

| Location | Field | Meaning |
| --- | --- | --- |
| Outer block | `"type": "image"` | Marks the block as a picture |
| Outer block | `source` | A nested object describing delivery |
| Inside `source` | `type` | The delivery method: `base64`, `url` or `file` |

**Inline bytes.** With `base64`, the picture itself rides inside the request. Three fields are involved: the `type`, a `media_type` naming the format, and `data` holding the encoded string. Here `encoded_chart` is a Python variable that already contains that string:

```python
{
    "type": "image",
    "source": {
        "type": "base64",
        "media_type": "image/png",
        "data": encoded_chart,
    },
}
```

**Web address.** With `url`, the block names where the picture can be found. The calling code neither downloads nor encodes anything; the address goes in unchanged:

```python
{
    "type": "image",
    "source": {
        "type": "url",
        "url": "https://platform.claude.com/docs/images/vision-example.jpg",
    },
}
```

**Uploaded file.** The third method, `file`, refers to a picture uploaded through the Files API.

**Formats.** Four media types are supported:

- `image/jpeg` for JPEG, the value to use with a .jpg file
- `image/png` for PNG
- `image/gif` for GIF
- `image/webp` for WebP

Keep the two vocabularies apart when filling in a block. Words such as `base64` and `url` belong in `source.type` and say how the picture arrives, while values such as `image/webp` belong in `media_type` and say what format it has.